Devon, a data engineer at a retailer, is writing a nightly job that loads each Slack member's share of Claude costs into a warehouse table. He needs the right URL, the right grouping and any special headers.

The call is `GET /v1/organizations/analytics/cost`, the cost endpoint of the Usage and Cost Analytics API, available on Claude Enterprise plans. Putting `claude_tag_user_id` in `group_by[]` splits spend for Claude Tag (Claude working in Slack) by attributed Slack user:

```
group_by[]=claude_tag_user_id
```

Because the endpoint is in beta, every single request has to carry this header, including the follow-up requests for later pages:

```
anthropic-beta: analytics-usage-cost-2026-08-24
```

Devon's job authenticates with an API key that has the `read:analytics` scope, created by the organization's primary owner. It should also accept a null user ID, which marks spend that has no attributed person.